# Help desk thread: "The Claude API says Authentication failed and nothing else"

**Developer:** My EC2 service uses Workload Identity Federation (WIF), trading an AWS STS token for Claude API access. The exchange returns `401` `authentication_error` with the message `Authentication failed`. Which field in the response explains why?

**Platform engineer:** That response is opaque, so the reason is not in it. Open the authentication history page in the Claude Console, `https://platform.claude.com/keys/workload-identity?tab=history`, and read the deny reason there.

**Developer:** Can I reproduce this without my application?

**Platform engineer:** Yes. From inside the workload, request a JWT with the AWS CLI and exchange it directly. No Anthropic SDK is needed:

```bash
JWT=$(aws sts get-web-identity-token \
  --region us-east-1 \
  --audience "https://api.anthropic.com" \
  --signing-algorithm RS256 \
  --duration-seconds 300 \
  --query WebIdentityToken --output text)

curl -sS https://api.anthropic.com/v1/oauth/token \
  -H "content-type: application/json" \
  -d @- <<JSON
{
  "grant_type": "urn:ietf:params:oauth:grant-type:jwt-bearer",
  "assertion": "$JWT",
  "federation_rule_id": "fdrl_...",
  "organization_id": "00000000-0000-0000-0000-000000000000",
  "service_account_id": "svac_...",
  "workspace_id": "wrkspc_..."
}
JSON
```

Substitute your own rule, organization, service account and workspace IDs.

**Developer:** The result is another 401. What should I suspect first?

**Platform engineer:** On the AWS side, the most frequent cause is a mismatch on `iss`, the token's issuer claim. Compare the `issuer_url` on your registered federation issuer with your account's STS issuer URL, shown under **IAM > Account settings** as **Get Token Issuer URL**. The two must match exactly.

**Developer:** They differed, and I have corrected the registration. What does success look like?

**Platform engineer:** The endpoint returns an `access_token` that starts with `sk-ant-oat01-`, together with `expires_in`, a value in seconds.